**Reading research before journal publication**

Work in the biological and health sciences can be read as a preprint, a manuscript made available ahead of its formal publication in a journal. To have Claude find, fetch and analyze such manuscripts, a researcher uses the bioRxiv / medRxiv connector from Claude for Life Sciences, which reaches both preprint servers. Anything obtained this way is non-peer-reviewed material.